**Using on-demand compaction: what your code does next**

On-demand compaction is the Claude API feature in which the API, and not your application, summarizes older turns. It returns a compaction block. Your code then has two jobs: make that block the start of `messages`, and take out the messages it summarizes. On models with preserved thinking, this is how recent turns stay in the conversation together with their thinking. The feature has conditions for kept thinking, and the thinking carries over only under them.